An advisor on a Claude Managed Agents agent has its own `model` value, and it needs updating at the same time as the agent's model when the agent moves to Claude Fable 5.2 or Claude Mythos 5.2. Set it to `claude-fable-5-2` or `claude-mythos-5-2`. The reason is a pairing rule: a Claude Fable 5.2 executor, meaning the model that the advisor assists, needs one of those two as its advisor. Moving an agent follows the Managed Agents steps for a new model, not the Messages API migration steps.